**Q: Our platform lacks the `compact-2026-09-04` beta, and keep-tail compaction keeps invalidating thinking on Claude Mythos 5.1. What code do I write?**

None for this cause. Preserved thinking on the Claude API checks that the history before each `thinking` block is unchanged, and keep-tail compaction has no natural append-only form without that beta. The fix is a decision:

1. Measure what the break costs.
2. Choose `prefix_mismatch_behavior` for production: `"error"` fails loudly, and `"drop_block"` loses the reasoning after the edit but keeps serving.
3. Set it explicitly.
4. Log `input_transformations` or the 400 errors either way.

Never run `"error"` in production while a measured-but-unfixed cause remains. Record the cause as measured and decided, with the setting and its cost, so nobody reopens the question.